Quiz packs for a pub-trivia app must have ten questions per round, no repeated answers and a mix of difficulty. The developer built a loop by hand: generate a pack, send it to a second prompt for scoring, paste the critique back, and repeat until it passes.

Claude Managed Agents (beta) offers that cycle as an outcome, a rubric-graded iterate loop. The client starts one by sending the `user.define_outcome` event to a session. A grader assesses the agent's work against the rubric, so the trivia app's checklist becomes the rubric and the home-made scoring prompt can be retired.

Evaluation is visible to the client. It surfaces as `span.outcome_evaluation_*` events among those the session streams back, which lets the app show that a pack is under review. Outcomes are enabled by the `managed-agents-2026-04-01` beta header.